While connecting Claude to a podcast network's private episode archive, a developer has her proxy settings and certificates ready on disk. She does not know which container image to run or where inside it those files belong.

The Docker Compose quickstart for MCP tunnels on Claude Platform, a research preview feature for calling private MCP (tool) servers, defines the proxy as the `mcp-proxy` service:

```yaml
services:
  mcp-proxy:
    image: us-docker.pkg.dev/anthropic-public-registry/images/mcp-proxy@sha256:d243d30642d39857a0579e465cb3b9bf3ae7c1141e83143bb6856777a31467a5
    volumes:
      - ./config/mcp-proxy.yaml:/etc/mcp-gateway/config.yaml:ro
      - ./data:/data:ro
    restart: unless-stopped
```

The image is pinned by its `sha256` digest. Her local `config/mcp-proxy.yaml` appears in the container at `/etc/mcp-gateway/config.yaml`, a different file name from the one on her disk. The `./data` directory, holding `tls.crt` and `tls.key`, appears at `/data`. Both mounts end in `:ro`, making them read-only. This setup is meant for local testing.